An IT automation engineer at a construction firm keeps a build image whose Anthropic tooling was pinned long ago. She has been asked to add a step that pulls employees' progress in Anthropic's Claude courses, either from a shell script or from Python, and is listing what to prepare.

The step uses the Admin API's Claude Academy enrollments endpoint, which returns each member's record in each course. When the call goes through one of Anthropic's client SDKs or through the `ant` CLI, Anthropic's command-line tool, the latest version of that SDK or CLI is required. Updating the pinned version comes first, before writing a Python call such as `client.organization.academy.enrollments.list(...)`.

Her list has two more items: an Enterprise Admin API key with the `read:academy` scope, and confirmation that the firm is a Claude Enterprise organization without HIPAA readiness enabled.